**"Off-pattern against our billing guidelines" in a Claude Cowork prompt**

The phrase "off-pattern against our billing guidelines" appears in the Claude Cowork prompt for an outside counsel review, in the request to flag entries from a law firm's billing data. Its job is to set the standard for a flag. With that wording, Claude measures entries against the company's own rules, such as its block-billing rule or staffing rule, and not against a generic textbook one.